`hooks/hooks.json` is the file that holds hook configuration in a Claude Code plugin. It sits under the plugin root, which is the plugin's own directory, and not inside `.claude-plugin/`, where components don't load. The file has a top-level `"hooks"` key. The value of that key takes the same shape as `hooks` in a Claude Code settings file.